An office IT helpdesk bot on Claude Sonnet 5.5 gets its tools from a ticketing connector. The connection drops now and then, and on reconnect the tool list comes back different, sometimes with a reworded description for a familiar name. The developer hoped that announcing the tools again mid-chat would smooth this over.

It does not. Under the `mid-conversation-tool-changes-2026-07-01` beta, `tool_addition` works by reference, so it cannot say "the same tool, now with a different description". A connector whose list changes on reconnect has no natural append-only form. Simply overwriting `tools` is an edit under preserved thinking, the Claude API check that ties each `thinking` block to the tools and messages that produced it.

Where the `inline-tools-2026-09-15` beta is available, the changed definition can be sent by value. Otherwise the recommendation is to freeze each tool's text per conversation and replay it.